**"Share chats that use connectors" in Claude organizations**

"Share chats that use connectors" is an organization setting on Claude Team and Enterprise plans. Connectors link Claude to outside apps and services. If the organization turns the setting off, users can't share chats that use connectors or synced content. The block extends to every chat in a project that has synced content.